New contractors at a retail company open Claude Code, type a first message and get a `400` error. They have learned to run `/model` and pick Sonnet by hand, after which requests work.

Their Claude apps gateway policy has an `availableModels` allow-list that excludes Claude Code's default model. Requests can fail with a `400` until the developer picks a listed model. The administrator fixes this by setting `enforceAvailableModels: true` in the same `cli` block of `gateway.yaml`:

```yaml
managed:
  policies:
    - match: { groups: [eng-contractors] }
      cli:
        availableModels: [claude-sonnet-4-6]
        enforceAvailableModels: true
```

When the list holds an alias such as `sonnet` or a built-in ID such as `claude-sonnet-4-6`, sessions start on one of those models, and the Default option in `/model` resolves to it. A list with no alias or built-in ID also needs `model` set to a listed ID, and an entry of `best` should become `opus`.